**Pre-Merge Checklist for Streaming Code in the Claude API C# SDK**

Run through these four checks before merging any change that streams a reply with the Claude API C# SDK. An aggregator, in the items below, is the SDK helper that gathers stream events during a loop and produces the complete `Message`.

1. **Count the passes.** Find every place that reads the result of `client.Messages.CreateStreaming(parameters)`. There should be exactly one per stream. The stream does not store its result, so a second read sends a second request to the API.

2. **Match the aggregator to the client path.** A stream made through `client.Beta.Messages` takes `BetaMessageContentAggregator`. A non-beta stream made through `client.Messages` is collected with `MessageContentAggregator`.

3. **Check where the final message is read.** The call to `aggregator.Message()` belongs after the `await foreach` loop has ended, and it returns the message that the SDK built.

4. **Search for `TryPickMessageStop`.** `RawMessageStreamEvent`, the type of each streamed event, has no method by that name. Replace any use of it with `TryPickStop`.

A non-beta handler that passes all four checks looks like this:

```csharp
var aggregator = new MessageContentAggregator();
await foreach (RawMessageStreamEvent streamEvent in client.Messages.CreateStreaming(parameters).CollectAsync(aggregator))
{
    if (streamEvent.TryPickStop(out var stop))
    {
        Console.WriteLine("Stop event received.");
    }
}
Message message = aggregator.Message();
```

The code reads the stream once, uses the aggregator that suits `client.Messages`, fetches the message on the line after the loop, and detects the stop event under its real method name.